**Limiting new cloud sessions to organization-shared environments**

An organization on a Team or Enterprise plan may want members to begin new Claude Code on the web sessions only in environments shared across the organization. Claude Code 2.1.347, dated December 14, 2026, made that possible. The control is a setting for Owners that switches off personal cloud environments, leaving the shared ones as the only choice for new sessions.